A team preparing brand voice guidelines can mix its materials freely: its own description of the brand's voice and values; conversation transcripts from Gong, Granola, Notion meeting notes or manual uploads; brand documents (PDF, PPTX, DOCX, MD, TXT) that are uploaded or come from connected platforms; and a discovery report produced by the discover-brand skill. Any combination of these four inputs is accepted by guideline-generation, a skill in Tribe AI's Brand Voice plugin for Claude Cowork.